Clusters and a UMAP for cross-technology single-cell data can be built on the latent space of a trained scVI model. The output of `model.get_latent_representation()` is saved under `adata.obsm["X_integrated"]`. Three scanpy calls follow in order: `sc.pp.neighbors(adata, use_rep="X_integrated")`, then `sc.tl.umap`, then `sc.tl.leiden`. This sequence forms the post-training stage of `integrate_cross_system`, the pipeline function provided by the sysVI reference of the scvi-tools skill in the bio-research plugin of `anthropics/knowledge-work-plugins`.